# Worked example: a research agent with and without clearing

The Claude Cookbook's context engineering example (published March 20, 2026) ran one research task on the Claude API twice. The agent read eight review files on model organisms through a `read_file` tool and saved notes with `record_finding`. The second run enabled tool-result clearing, which replaces older tool results with placeholders, through the `clear_tool_uses_20250919` edit and the beta `context-management-2025-06-27`, with a trigger of 30,000 input tokens and `keep` set to 4.

| Run | Turns | File reads | Peak context |
|---|---|---|---|
| No clearing | 5 | 8 | 335,279 tokens |
| Clearing | 7 | 8 | 173,137 tokens |

Clearing fired four times. The first event, at turn 4, cleared 4 tool results and freed about 163,817 tokens. Counts of this kind come back in the response field `context_management.applied_edits`, which states how many tool uses and tokens were cleared, so two configurations can be compared directly.

The peak of 173,137 sat far above the trigger. That followed from `keep`: the newest tool results survive a clearing, and in this task they were long documents.

What the clearing run gave up was the earlier reads, which were gone from the conversation. An agent in that position can write its answer from its notes plus the surviving results, or it can call `read_file` again to bring the content back. The quality of the notes decides how safe the first route is, because a detail that the agent saw in a cleared file and didn't record can be missing from the final synthesis.